**Is there a way to work with my Bruno API collections from inside Claude?**

Yes. Bruno is a plugin listed in the Claude marketplace, and its listing describes it as a way to "Discover, inspect, edit, and run your Bruno API collections from Claude." That covers four kinds of work. You can find the collections you have, look at what they contain, make changes to them, and execute them, all from Claude. The plugin is therefore not limited to reading, since editing and running are part of what it offers. Its marketplace page is at https://claude.com/marketplace/plugins/bruno and has an "Add to Claude" button.